A status script that Ingrid wrote for her Claude Code jobs broke after she tidied up the command line. She had moved all the options to the front, and now the script reports `unknown option` instead of printing its list of sessions.

Flag position matters for `claude agents`, the command behind agent view (in research preview). `--settings`, `--setting-sources`, and `--plugin-dir` can be placed before or after the word `agents`. `--add-dir` and `--mcp-config` should stay after it: if either one comes before `agents`, `claude agents --json`, which prints sessions as a JSON array, fails with an `unknown option` error.

```bash
# Fails with "unknown option"
claude --add-dir ../shared-lib agents --json

# Correct placement
claude agents --json --add-dir ../shared-lib
```

Ingrid fixes the script by moving `--add-dir` back behind `agents`, and she can leave `--settings` wherever she prefers.